**The `--marketplace` option of `/plugin install` in Claude Code**

`--marketplace` is an option of the `/plugin install` command that Claude Code 2.1.275 added on September 17, 2026. Its form was:

```
/plugin install <plugin> --marketplace <source>
```

Here `<plugin>` is the plugin to install and `<source>` identifies the marketplace. When the command was run this way, Claude Code offered to add that marketplace first and then installed the plugin.